**Swapping a tag on a project that is full**

A Claude project that already has values for 16 tag keys is at its maximum, and archived tag keys are included in the count. Adding a different tag still takes only one request, provided the same request removes an existing tag by sending `null` for its key. This works because the limit is measured on the final state. The method involved is Update Project Tags in the Admin API for project tags, a beta for eligible Claude Enterprise organizations.